The draft skill of the legal-clinic plugin (in Anthropic's claude-for-legal repository) states its purpose in terms of how clinic students use their time. According to the skill, students spend enormous time on first drafts of documents whose educational value is in the analysis and strategy, not in formatting a caption or writing "Dear Judge." The skill therefore builds the first draft from case notes and practice-area templates, so that the student's time goes to the thinking.